**Q: Moving a nightly job to Claude's Message Batches API for the 50% price cut. What's the skeleton of the Python script?**

The script has four stages: prepare, create, poll and collect.

```python
import time

# 1. requests is a list of Request objects that you prepared
# 2. Create
batch = client.messages.batches.create(requests=requests)

# 3. Poll
while True:
    batch = client.messages.batches.retrieve(batch.id)
    if batch.processing_status == "ended":
        break
    time.sleep(10)

# 4. Collect
for result in client.messages.batches.results(batch.id):
    print(result.custom_id, result.result.type)
```

Each `Request` pairs a `custom_id` with the Messages API parameters in `MessageCreateParamsNonStreaming`. Processing is asynchronous, so `create()` returns a batch object and the script calls `retrieve()` repeatedly, sleeping in between, until `processing_status` equals `"ended"`. Most batches finish within 1 hour and the maximum is 24 hours, so the nightly job should allow for that wait.